A hardware company's test bench has Claude launch firmware checks from the shell. The Python developer's home-made timer kills the shell when a check stalls, but helper processes keep running.

With the Claude API's bash tool (`bash_20250124`), timeouts belong to the application, and the kill should target the process group: the shell plus every process the command started. Below, `session` is the application's wrapper around one bash process (`session.process`), started through `subprocess.Popen` with `start_new_session=True` so that it has its own group. Its `execute_command` method runs a command, and `restart` replaces the shell.

```python
import concurrent.futures
import os
import signal


def execute_with_timeout(session, command, timeout=30):
    with concurrent.futures.ThreadPoolExecutor(max_workers=1) as pool:
        future = pool.submit(session.execute_command, command)
        try:
            return future.result(timeout=timeout)
        except concurrent.futures.TimeoutError:
            os.killpg(session.process.pid, signal.SIGKILL)
            session.restart()
            return f"Error: command did not finish within {timeout} seconds"
```

The timeout message goes back to Claude as a `tool_result` with `is_error` set to `true`.